**Q: What do I need before I can use the Mitratech Legal plugin in Claude? Is a TeamConnect login enough?**

A login alone isn't enough. The Mitratech Legal plugin for Claude has two prerequisites. First, it requires Mitratech TeamConnect with the ARIES™ module. Second, it needs an MCP server, and that server is set up by your ARIES administrator. The setup steps are published at docs.aries.ai/claude. You do still use your login: you sign in to the plugin with your own TeamConnect account. If you aren't sure whether the MCP server exists yet, your ARIES administrator is the person responsible for setting it up.